**The `endpoint.url_validation` request**

`endpoint.url_validation` is the request Zoom sends to a Team Chat bot's Bot Endpoint URL when the developer saves the bot's endpoint settings in Zoom Marketplace. According to the chatbot setup example in the partner-built Zoom plugin (Anthropic's knowledge-work-plugins repository), a green checkmark appears if the validation succeeds. The example's webhook handler recognizes the request by its event name and passes it to a dedicated function:

```javascript
case 'endpoint.url_validation':
  return handleUrlValidation(req, res);
```